Editing a hosted agent's system prompt can be as ordinary as editing a Markdown document when Claude Managed Agents resources are kept as files. The prompt is the document's body. Above it, a YAML frontmatter block gives the agent's `name` and `model` along with its `tools`, `mcp_servers` and `skills`. Sandbox settings stay out of that document and go in a separate YAML file, `environments/<name>.yaml`. The Markdown document itself is the agent file, `agents/<name>.md`.